**Q: I noticed a skill called "runbook" in one of Anthropic's GitHub repos. What is it and what does it do?**

It belongs to the Operations plugin in the repository anthropics/knowledge-work-plugins, where its definition is the file `operations/skills/runbook/SKILL.md`. The skill creates or updates an operational runbook, a step-by-step procedure for a recurring task. It handles both cases: writing a new runbook, and revising one that already exists. The Operations plugin is primarily designed for Cowork, Anthropic's agentic desktop application, and it also works in Claude Code. The plugin's README lists the skill among its slash commands as "Create or update an operational runbook — step-by-step procedures for recurring tasks".